**Q: What changed internally for Vambe's engineers after moving to Claude?**

They spent far less time fixing problems. The Claude Platform case study on Vambe, a Chilean startup building conversational AI for mid-sized Latin American businesses, reports that debugging fell from 40% of the engineering team's workload to 10%. That drop freed 120 hours per month, which became available for feature development. A second operational number moved as well: customer onboarding, the time needed to bring a new customer onto Vambe's platform, went from seven days to three days.